**I want a model to judge whether my plugin's answer is any good. How do I write that check for `claude plugin eval`?**

Use an `llm` grader. In a Claude Code plugin eval case (v2.1.269 or later), each file under the case's `graders/` directory is one check applied after the run. For a model-judged check, set `type: llm` in the frontmatter and use the body for a rubric that the judge model applies, written as concrete PASS and FAIL conditions:

```markdown
---
type: llm
---

PASS if <what a correct response contains>.
FAIL if <what a wrong or missing response looks like>.
```

Save it under a name such as `graders/criteria.md` and replace both placeholders. Judge calls are real model calls that count against your plan's usage or API bill.